To give a marketplace's plugins a default installation setting (the setting for who can use a plugin), a Claude Enterprise integration calls `POST /v1/organizations/plugin_marketplaces/{marketplace_id}` in the Plugins API. That request needs the marketplace's ID, which can be found with `GET /v1/organizations/plugin_marketplaces`. With the ID in hand, retrieving that one marketplace is a matter of `GET /v1/organizations/plugin_marketplaces/{marketplace_id}`.